A department head is preparing a vote on which of three projects the team should take on next quarter. He worries that once the first few answers appear on screen, everyone else will follow the majority. He also expects to rearrange his questions several times before the meeting.

The Menti plugin for Claude, made by Mentimeter, addresses both concerns. After Menti creates interactive slides from a description, the user can edit and reorder them as much as they like. The user then chooses how audience responses are shown: visible to everyone, or kept private. Mentimeter's listing gives the reason for the private option as reducing bias. For the project vote, the department head can move the questions into the order he wants and keep the responses private so that early answers do not sway later ones.